A high school computing teacher is preparing a lesson on the small pieces of data that websites store in a browser, and she wants a real site that her students already know as the example. Anthropic's websites suit the lesson because Anthropic sorts its cookies into three categories. Necessary cookies provide basic functionality and cannot be refused. Analytics cookies enhance the performance of Anthropic's Services, and marketing cookies help Anthropic market those Services; neither of these two kinds is necessary to deliver them.

Anthropic describes each category in a table that gives the cookie name, purpose, domain, first or third party, and lifespan. Those tables may be updated from time to time, so she should check the current version before class. For students who ask how and why Anthropic uses cookies, she can point to Anthropic's Cookie Policy.